# Annotated script: refreshing idle sessions on Docker Compose with the Python SDK

This short Python script belongs in the unpause routine of a self-hosted Claude Managed Agents server. Run it as an administrator, from a terminal that points at your own server.

```python
client = Anthropic()

for session in client.beta.sessions.list(
    agent_id="agent_local_011CYm1BLqPXpQRk5khsSXrs", statuses=["idle"]
):
    print(session.id, client.beta.sessions.update(session.id).updated_at)
```

**The listing.** `client.beta.sessions.list` is filtered by the agent's ID and by `statuses=["idle"]`. Substitute your own agent ID.

**The update.** `client.beta.sessions.update` receives the session ID and nothing else. The empty request is deliberate: an update with no changes is what resets a session's idle time. Every session that is idle or `paused` should receive one.

**The output.** Each line shows a session ID next to the `updated_at` value from the update's result.

**Why Docker Compose operators need it.** The stack checks for idle `/workspace` volumes every hour and at a restart. Idle time can go on counting while an agent is paused, and after the unpause, the next check can delete a volume that has passed the idle limit.

**When to run it.** The window for a paused agent is narrow. Hold off while the agent's status is still `pausing`, run the script once it reads `paused`, and unpause directly afterward. Skipping the reset means that a session over its limit can lose `/workspace` soon after the agent becomes `active` again.